**Worked example: three Zoom calls with Zoom Rivet**

Zoom Rivet is Zoom's official API client library. The OpenAPI reference in the partner-built Zoom plugin for Claude (anthropics/knowledge-work-plugins) says Zoom recommends it over the outdated OpenAPI specifications, and it gives a TypeScript example that this page follows.

The package comes from npm:

```bash
npm install @zoom/rivet
```

Constructing the client takes three credentials, each read from an environment variable: `ZOOM_ACCOUNT_ID` for `accountId`, `ZOOM_CLIENT_ID` for `clientId` and `ZOOM_CLIENT_SECRET` for `clientSecret`.

```typescript
import Zoom from '@zoom/rivet';

const zoom = new Zoom({
  accountId: process.env.ZOOM_ACCOUNT_ID,
  clientId: process.env.ZOOM_CLIENT_ID,
  clientSecret: process.env.ZOOM_CLIENT_SECRET,
});

// Create a meeting
const meeting = await zoom.meetings.create({
  userId: 'me',
  body: {
    topic: 'My Meeting',
    type: 2,
    duration: 60,
  },
});

// List users
const users = await zoom.users.list();

// Get recordings
const recordings = await zoom.cloudRecordings.list({
  userId: 'me',
  from: '2024-01-01',
  to: '2024-01-31',
});
```

In the first call, `userId` sits outside the `body` object, while `topic`, `type` and `duration` go inside it. The second call, `zoom.users.list()`, is made with no arguments. The third bounds its range with two date strings, `from` and `to`, which here span January 2024.

Nothing in the example requests or passes a token, which matches the plugin's statement that Rivet manages tokens automatically. The plugin also credits Rivet with built-in helpers for pagination and built-in retry logic for rate limiting. A developer working from Zoom's OpenAPI specifications instead handles authentication, pagination and rate limiting manually.